**I'd love to have risk detection send alerts to my inbox so I don't have to keep the console open. We're on self-hosted Claude Managed Agents and haven't configured any mail stuff. Does that matter?**

It does. Risk detection's email alerts depend on email being set up on your server first, so handle that before you count on receiving any.

Turning on the feature is a separate task in the console: select **Risk detection**, click **Turn on risk detection**, uncheck any agents to leave out, and click **Turn on for all agents**. That last click starts a check immediately, sending recent session content to your inference provider in calls billed to you. Findings appear on the **Risk detection** page when the check ends.